Before booking an afternoon for the work, a contractor building a museum's audio-guide script writer wants to know what to request from the client. The app runs on the museum's kubeadm cluster and should reach the Claude API using the pod's own cluster-signed token.

That approach is Workload Identity Federation (WIF), and two items belong on the request list.

First, the cluster's API server needs the `--service-account-issuer` flag configured. Most distributions set it by default, and kubeadm clusters typically use `https://kubernetes.default.svc.cluster.local`. Since the contractor has no direct access to the API server configuration, the museum's platform team can confirm the value.

Second, the contractor needs permission in the Claude Console, for the museum's Anthropic organization, to create service accounts, federation issuers and federation rules.

Anthropic must also be able to validate token signatures, through either a publicly reachable JWKS endpoint or keys registered in `inline` mode.